The on-page checklist of `/seo-audit`, a skill in Anthropic's Marketing plugin at anthropics/knowledge-work-plugins, covers links, images and addresses. For internal linking, pages should link to related content, orphan pages are identified, and anchor text should be descriptive. All images should have descriptive alt attributes, with keywords included where relevant. URLs should be clean and readable, include keywords, and avoid excessive parameters or depth.